**Framing instructions with modifiers**

Framing with modifiers means extending a bare instruction with wording that calls for higher quality and greater detail. It can improve output when a prompt is migrated from an earlier generation to current Claude models, which include Claude 4.6 and later models and Claude Haiku 4.5.

Bare instruction:

```text
Create an analytics dashboard
```

With modifiers:

```text
Create an analytics dashboard. Include as many relevant features and interactions as possible. Go beyond the basics to create a fully-featured implementation.
```